**Choosing a backup model when the primary request uses fast mode**

*Does it matter which model I list as the fallback, or will any do?*

It matters. A fast mode request carries `speed: "fast"`. When that request is refused, client-side fallback (the beta SDK middleware for the Claude Messages API) sends your original request to the next model in your list, and the retry keeps `speed: "fast"`. If the fallback model lacks fast mode, the retry can fail. That leaves two ways to set things up: list fallback models that have fast mode, or remove the `speed: "fast"` setting so that the retry can run on a model without it.